**Odd response with Resumable Messages enabled: how do I tell Anthropic?**

*I'm trying the Resumable Messages beta on the Claude API (header `resumption-2026-10-08`), which lets me continue an unfinished turn with a resumption token. One response looked wrong, and none of the usual fixes describe it. What should I hand over to report it? The token?*

Send the request ID of that response to Anthropic support. For a request that enables Resumable Messages, the request ID is the item to supply when you report an unexpected response. The resumption token has a different job: you send it to the API to resume the turn.

Some failures have a direct fix. A 400 `invalid_request_error` carries a code in `error.details.error_code`; for `resumption_token_invalid`, you send the token unchanged.